A finance manager named Tomás rewrote twenty cells on one tab of a large workbook this morning. He wants those cells checked and has no time for a review of every tab.

In Anthropic's anthropics/financial-services repository on GitHub, the earnings-reviewer plugin's audit-xls skill lets the scope determine the depth of an audit. There are three scopes:

- **selection** covers just the currently selected range.
- **sheet** covers the current active sheet only.
- **model** covers the whole workbook, including financial-model integrity checks such as balance sheet balance, cash tie-out, roll-forwards and logic sanity.

Tomás should highlight his twenty cells and say that he wants the selection audited. The skill tells Claude to use a scope that the user has already given. If Tomás names none, the instruction is to ask him, "What scope do you want me to audit?", and to offer the three choices.